**Worked example: producing a Zoom Meeting SDK signature**

A Meeting SDK join needs two things, according to the Zoom plugin's `build-zoom-meeting-sdk-app` skill: an SDK signature and an SDK join call. A REST `join_url` does not serve as the join payload. For production on the web the skill requires a backend, because the SDK Secret must never be exposed in client code. Its Node.js endpoint accepts `meetingNumber` and `role` and returns the signature with the SDK key:

```javascript
const KJUR = require('jsrsasign');

app.post('/api/signature', (req, res) => {
  const { meetingNumber, role } = req.body;
  const iat = Math.floor(Date.now() / 1000) - 30;
  const exp = iat + 60 * 60 * 2;
  
  const header = { alg: 'HS256', typ: 'JWT' };
  const payload = {
    sdkKey: process.env.ZOOM_SDK_KEY,
    mn: String(meetingNumber).replace(/\D/g, ''),
    role: parseInt(role, 10),
    iat, exp, tokenExp: exp
  };
  
  const signature = KJUR.jws.JWS.sign('HS256',
    JSON.stringify(header),
    JSON.stringify(payload),
    process.env.ZOOM_SDK_SECRET
  );
  
  res.json({ signature, sdkKey: process.env.ZOOM_SDK_KEY });
});
```

Suppose a request arrives at Unix time 1700000030 with the meeting number "123 456 7890". The server sets `iat` 30 seconds back, to 1700000000. It adds two hours, or 7,200 seconds, so `exp` and `tokenExp` both equal 1700007200. The regular expression strips every non-digit, which makes `mn` equal to "1234567890", and `role` is parsed as a base-10 integer. The `jsrsasign` library then signs the result as an HS256 JWT (JSON Web Token) with `ZOOM_SDK_SECRET`.

The two returned values match two fields of `ZoomMtg.join()` in the full-page Client View: `signature` and `sdkKey`. The remaining fields are `meetingNumber`, `userName` and `passWord` (camelCase, capital W), together with the `success` and `error` callbacks.